**Q: Am I right that in claude-agent-sdk-typescript the host list alone doesn't do the blocking, and it's the mode setting that does?**

Yes. In the anthropics/claude-agent-sdk-typescript repository, `.github/egress-firewall.yaml` lists the hosts that workflow jobs calling Claude may reach, besides any that GitHub's firewall allows by default. The setting that makes the firewall block the rest is this line:

```yaml
mode: enforce
```

For that reason the repository's CLAUDE.md tells Claude Code and other coding agents to keep `mode: enforce` when they work on workflows. An automated check backs up the rule: `.github/workflows/workflow-hardening.yml` fails when the allow list is not `mode: enforce`.